Niche state grants, small family foundations and hyper-local opportunities go unfound by nonprofits because no one database indexes all of them, according to a plugin listing in the Claude marketplace. The same listing calls these funding options the long tail and contrasts them with the big programs that most databases cover. Surfacing that long tail as well as the large programs is what the plugin, Granted, claims to do.